A documentation lead has a workflow that hands Claude the same instruction whenever a chosen GitHub event fires. It was written for the beta of the action, and while moving it to the newer version he needs to know where that instruction text belongs.

In v1 of the Claude Code GitHub Action, which runs Claude Code inside repository workflows, the text belongs in `prompt`. Upgrading from beta means replacing the `direct_prompt` input with `prompt`:

```yaml
# beta
direct_prompt: "Summarize the changes in this pull request"
# v1
prompt: "Summarize the changes in this pull request"
```

The `prompt` input holds instructions for Claude as plain text or as a skill invocation. If it is omitted, Claude responds to the trigger phrase instead, which is `@claude` by default. The `uses` line also changes from `@beta` to `@v1`.